Suppose a library-cataloguing agent on Claude Haiku 5.5 must see "Check for duplicate editions" whenever a lookup returns, but the team has chosen not to enable betas. The one-turn `role: "system"` message with `clear_at` needs the beta `mid-conversation-system-clear-at-2026-08-21`, so it is unavailable to them.

The Claude API alternative is a `text` block placed after the `tool_result` blocks in the same user message:

```json
{"role": "user", "content": [
  {"type": "tool_result", ...},
  {"type": "text", "text": "Check for duplicate editions."}
]}
```

Earlier copies stay in the history. Deleting one would edit the prefix that prompt caching matches, causing a miss from there and, on Claude Haiku 5.5, invalidating every later thinking block. If the team moves to Claude Sonnet 5.5, neither this form nor the `clear_at` message should be sent after every tool result, because that model can ignore them.